**Saving only half of a Zoom refresh**

Code that pulls just `access_token` out of a Zoom refresh response and writes it to the database breaks on the following refresh. The stored refresh token has already been replaced by a new one that the app never saved. Both the access token and the refresh token have to be updated after each refresh. According to the partner-built Zoom plugin's token-lifecycle guide (anthropics/knowledge-work-plugins), this common slip makes the next refresh fail with error 4735 "Invalid refresh token".

```javascript
// ❌ WRONG: Not saving new refresh token
const response = await refreshToken(old_refresh_token);
const { access_token } = response.data; // Only saving access token

await updateUserTokens(userId, { access_token }); // Refresh token not updated!
```